diligence-issue-extraction, part of the corporate-legal plugin in Anthropic's claude-for-legal repository, includes two handoffs in its top-level steps. Before reading any documents, Claude is told to check `ai-tool-handoff` and, if the category is bulk and a tool is configured, to hand off first. Once findings have been written in house memo format, consents are handed off to the closing checklist.